Grant writers using a proposal-drafting tool stare at a spinner for minutes while an agent works, and the developer wants them to watch progress as it happens. Claude Managed Agents delivers a session's events as a live stream over SSE (server-sent events). In the Python SDK, the call sits in the beta namespace as `client.beta.sessions.events.stream`. It takes the session's ID, works as a context manager, and yields events one at a time to an ordinary `for` loop.

```python
with client.beta.sessions.events.stream(
    session_id=session.id,
) as stream:
    for event in stream:
        print(event.type)
```

Each event has a `type`, such as `agent.message` or `session.status_idle`, for the tool to branch on. The stream carries only events that occur after it opens. It can also fail or end before the turn finishes, so the tool reconnects until a status event ends the turn.